Dmitri saves conversations from a tutoring app to a database and rebuilds them for each new turn. His storage schema assumes that advice from a server-side tool always comes as readable text, and some saved rows have an empty text column. The block concerned in the beta Claude Messages API is `advisor_tool_result`, which holds the result of the `advisor` server tool. It requires `content` and `tool_use_id` and accepts an optional `cache_control`.

Its `content` has three possible shapes. An `advisor_result` has `text` and an optional `stop_reason`. An `advisor_redacted_result` has `encrypted_content` and an optional `stop_reason`, with no `text` field. An `advisor_tool_result_error` reports a failure. Dmitri should store all three shapes. The readable one looks like this:

```json
{
  "type": "advisor_tool_result",
  "tool_use_id": "srvtoolu_abc123",
  "content": {"type": "advisor_result", "text": "Start with the fraction example."}
}
```